**Q: My Claude Code subagent sometimes keeps going far longer than I'd like. Can I cap it, and do I lose its work when the cap hits?**

Add `maxTurns` to the subagent's frontmatter. It sets the largest number of agentic turns the subagent takes before it stops.

```yaml
---
name: repo-auditor
description: Audits a large repository and reports what it finds
maxTurns: 20
---
```

Hitting the limit doesn't throw the work away. Claude Code hands back the subagent's output and marks it as partial, and Claude can resume that subagent so it carries on. The partial marking needs Claude Code v2.1.246 or later. Note the camelCase spelling `maxTurns`, since Claude Code silently ignores frontmatter fields it doesn't recognize.